Four people make up the whole staff of Yuki's construction scheduling company, and a national contractor is considering a three-year deal. She worries about who will sort tickets, chase renewals and send regular reports. In Anthropic's Founder's Playbook for AI-native startups, Claude Cowork runs this operational layer of enterprise support. It covers ticket routing, escalation workflows, documentation updates triggered by product changes, renewal tracking, and the reporting cadences that enterprise customer success relies on. Claude drafts the written materials and Claude Code hardens the codebase and builds support tooling. The playbook says the three together give a small team the support posture of a much larger organization, and that this posture is what a startup must demonstrate in order to sign a multi-year enterprise contract.